An amateur-astronomy app, built on Claude in Microsoft Foundry, keeps one long conversation per observing season. At the end of each night its code condenses the history and strips old tool output. The developer now wants replies to begin sooner by no longer resending the conversation.

Message threads (beta) stop that resending, but they conflict with the nightly cleanup. Threads do not support compaction on demand, where the app chooses the moment to compact, and they do not support most context editing.

One route remains. Threshold compaction compacts the conversation when it reaches a token threshold, and threads accept one form of it on the Claude API, Claude Platform on AWS, and Claude in Microsoft Foundry. The developer either moves to that accepted form and adopts threads, or keeps her on-demand cleanup and continues without them.